An IT lead at a game studio has finished setting up Claude Desktop for forty artists and writers. He never touched any reporting options and tells his team that nothing about crashes or app usage gets reported until someone opts in.

The default is the reverse. In a deployment managed by the Enterprise Admin Console, essential telemetry (crash and error reports) and non-essential telemetry (product analytics) are both on until an administrator turns them off on the **Telemetry & updates** page. Neither kind contains prompt or response content. Claude Desktop's usual telemetry categories, keys, and egress hosts apply unchanged under the console. One exception applies from Claude Desktop 20.3155.0: an organization's data terms, such as zero data retention, can also turn off essential telemetry. To stop either kind himself, the IT lead uses the **Telemetry & updates** page.